A first look at the web console of self-hosted Claude Managed Agents doesn't require an administrator to configure single sign-on, HTTPS, and identity provider settings. If the goal is only to try the console on a single machine, there is a shorter path that takes the place of that setup. It relies on the mock sign-in provider included in the release.